`session.rtms_started` is the webhook event for Zoom Realtime Media Streams (RTMS) when building for Zoom Video SDK, according to the zoom-rtms skill in the Zoom plugin for Claude. The skill notes that this payload uses `session_id` and not `meeting_uuid`. It refers readers to its Webhooks reference, `references/webhooks.md`, for payload details.